500 Internal Server Error and 529 Overloaded are two Claude API statuses with separate causes. A 500 (`api_error`) comes from a temporary Anthropic service issue or a bug in API processing. A 529 (`overloaded_error`) comes from high API demand or from service capacity being reached. The first fix is identical for both: retry with exponential backoff, waiting longer after each failed attempt.